**`gen_ai.response.time_to_first_chunk` and `gen_ai.output.messages` on `anthropic.chat.completions.create`**

`gen_ai.response.time_to_first_chunk` is a `double` attribute of the Claude API's `anthropic.chat.completions.create` OpenTelemetry span, emitted for the OpenAI-compatible endpoint. It exists only when the response streams, and it measures the seconds until the first chunk that carries content or a tool use. `gen_ai.output.messages`, a content attribute stored as a JSON string, behaves as it does on `anthropic.messages.create`, except that it includes only the text and tool uses that the endpoint returns.